**Q: Does the Claude Code extension for VS Code pay attention to `NODE_EXTRA_CA_CERTS`? I believe it handles certificates the same way as the command-line tool these days.**

Your belief matches what Claude Code 2.1.307 changed. In that release, the VS Code extension's own requests began to filter their trusted certificates as the CLI does, and voice dictation in the extension got the same filtering.

On `NODE_EXTRA_CA_CERTS`, the extension's own requests were also changed to trust the file which that variable names, whether it is named in the environment or in user settings. The changelog lists that part for the extension's own requests. Its entry for voice dictation mentions only the certificate filtering.